**The two halves of a Zoom App**

The partner-built Zoom plugin in Anthropic's knowledge-work-plugins GitHub repository includes an architecture reference for Zoom Apps. It defines a Zoom App as a web application that runs inside the Zoom client's embedded browser, the browser view that Zoom hosts within its own client.

Such an app has two parts. The frontend is a web app written in HTML, CSS and JavaScript, together with the `@zoom/appssdk` package, and it is loaded inside Zoom. The backend is the developer's own server, which handles OAuth, REST API calls and business logic.

The frontend communicates in two directions. Toward Zoom, it uses `@zoom/appssdk`, the SDK that bridges the page and the Zoom client's APIs for meeting, user and UI:

```javascript
import zoomSdk from '@zoom/appssdk'
zoomSdk.config({...})
zoomSdk.getMeetingContext()
```

Toward its own server, it makes ordinary web requests such as `fetch('/api/data')`. The plugin's architecture diagram shows that server as Express on Node.js and gives it four jobs: OAuth token exchange, REST API calls, business logic and token storage.

The engine that renders the frontend depends on the platform. Windows uses WebView2, which is based on Chromium and which the reference describes as modern, with good DevTools. On macOS the engine is WKWebView, built on WebKit, with Safari-like behavior. iOS also runs WKWebView and Android runs WebView, both with a mobile viewport. Some surfaces use CEF (Chromium Embedded), and camera mode is one of them.